To control who may call which API route on Claude Platform on AWS, an administrator writes AWS IAM policies, because every route is tied to an IAM action. In a policy, such an action appears in a form like `aws-external-anthropic:CreateInference`. The part before the colon, `aws-external-anthropic`, is the IAM service prefix and the namespace shared by all the actions. The kind of resource that this service exposes to IAM is called `workspace`.